Viktor runs his company's OpenTelemetry (OTel) collector. He finds `[3P telemetry] OTEL diag error` in Claude Code output from a developer's machine and spends an afternoon inspecting a collector that turns out to be healthy.

The label could mislead. Before Claude Code 2.1.248 (August 27, 2026), failures in exporting Anthropic's own telemetry were logged under that text. That release changed them to log at debug level as `[Anthropic telemetry]`, so they would not be mistaken for a failure of the user's collector.

Viktor's first step is to have the developer run `claude --version`. On an older version, the message he saw may describe Anthropic's export and not his pipeline. On 2.1.248 or later, such failures carry the `[Anthropic telemetry]` label at debug level, which separates them from trouble with his own collector.